Five platform reads feed an alternative-investments brief in Anthropic's Claude for Financial Advisors plugin. Orion Connect and Envestnet cover the liquid book; iCapital, Addepar and CAIS cover the alts book; and Addepar's read also carries the liquid-book fields because that platform serves both. To get every result back inside the same turn, the alts-brief skill sends the reads together in one message and in the foreground (`run_in_background: false`), each as its own `Agent(claude-for-financial-advisors:source-extract)` call.